**The reach of an approval with async tools**

An `ask` permission puts one tool call on hold until the client sends `user.tool_confirmation`, and the hold goes no further than that call. In a Claude Managed Agents (beta) session with async tools, any call that waits on the client leaves the agent's other work free to continue. Developers who count on an approval to hold back an action need to design around this single-call scope.